A logistics company's restart script force-kills its route-planning worker every night. Dispatchers notice that the agent's latest notes on delivery windows sometimes vanish, and folders pile up under `/mnt/memory/` on the host.

The cause is the kill. With Claude Managed Agents (beta) on a self-hosted environment, the worker downloads each attached memory store into a local directory and uploads the agent's edits when it syncs. A worker that is killed instead of stopped gets no teardown at all. Edits not yet synced are lost, and the store directories remain on disk. Those leftovers cause further trouble, because the worker fails a work item when anything already exists at a store's path.

The script should stop the worker gracefully. A graceful stop during a session still uploads new and changed memory files and removes the store directories, though it sends no deletions to the store.